After three acquisitions, a property-management group runs tenant-message triage on several clouds. An engineer searches every repository for `claude-haiku-4-5-20251001`, replaces it, and finds that some services still call Claude Haiku 4.5.

The search missed them because the Claude Haiku 4.5 ID is spelled differently by platform. Each of these becomes `claude-haiku-5-5` for Claude Haiku 5.5:

| Platform | Claude Haiku 4.5 ID to replace |
| --- | --- |
| Claude API | `claude-haiku-4-5-20251001` or `claude-haiku-4-5` |
| Claude Platform on AWS | `claude-haiku-4-5` |
| Microsoft Foundry | `claude-haiku-4-5` |
| Claude Models on Google Cloud (Anthropic managed) | `claude-haiku-4-5-20251001` |
| Claude Models on Google Cloud (Google managed) | `claude-haiku-4-5@20251001` |

The Google managed form puts `@` before the date where the others use a hyphen. Any service on Amazon Bedrock needs separate handling, since its IDs are prefixed and do not become plain `claude-haiku-5-5`.